**Q: If a code fails validation early in the Prior Authorization Review skill and the reviewer carries on anyway, how does the later recommendation know about it?**

The failure is kept on record. The Intake & Assessment subskill of this anthropics/healthcare skill tells Claude to store the validation failure status whenever an ICD-10 diagnosis code or a CPT/HCPCS procedure code is invalid. The reason is Step 5, the Medical Necessity Assessment, which checks code validity under the decision rules in rubric.md, the file that holds the skill's decision policy. Under that rubric, a request with invalid codes results in PENDING status, which asks for code clarification or a corrected submission.